**Q: Just connected bioRxiv to Claude and I'm staring at an empty chat box. What do people actually ask it?**

Three uses of Claude's bioRxiv connector are typical:

- **Literature monitoring** keeps you current before formal publication: "Find all neuroscience preprints posted in the last 30 days related to Alzheimer's disease."
- **Publication tracking** shows which preprints reached peer-reviewed journals: "Which bioRxiv preprints have been published in Nature journals in the past 6 months?"
- **Funding agency output monitoring** finds a funder's preprints by ROR ID, the identifier used for funder searches, and follows their outcomes: "Show me bioRxiv preprints funded by the Wellcome Trust and track their publication outcomes."

Preprints themselves are screened but not peer-reviewed.